**Bottom line: what makes a Claude Code plugin agent get picked reliably?**

According to the plugin-dev agent triggering guide in the anthropics/claude-plugins-official repository, the answer is prose that describes situations. Its conclusion is one sentence: "Reliable triggering comes from prose descriptions of the situations an agent should respond to." Triggering means the agent being dispatched when it should be. In an agent file, those descriptions live in two places. The `description:` field in the YAML frontmatter carries a short flat-prose summary of the trigger scenarios, and the "When to invoke" section of the body holds the detailed scenarios as prose bullets.